**Isn't "account tracking" in Claude Cowork just the same thing as account research?**

No, they're separate example tasks with different outputs. Account tracking in Claude Cowork reports account health as green, yellow, or red, and it comes with this week's two moves. You get a color rating and two actions for the week.

Account research returns a one-page brief on what changed and where you fit, which sales teams can use before a first call. Pick tracking when the question is how healthy an account is and what to do about it this week. Either way, Cowork works by handoff: you brief Claude, step away, and review the result when you come back.